# Troubleshooting: a Claude Enterprise user sees "Request more" and can't send messages

**Applies to:** Enterprise plan organizations that use pooled group budgets (beta), where a group shares one monthly amount in addition to each user's own monthly spend limit.

**Symptom.** A message with a "Request more" button appears in the user's message box.

**Cause.** Every request counts against the user's own monthly spend limit and against the group's pooled budget. The user is stopped in one of two cases: their own limit has run out, or every pooled budget available to them is used up. When the pool is the cause, the message says their team's shared budget has run out.

**Finding the group.** The user can't read the group off that message, because users never see the group's name or the pooled budget amount. Their request appears for admins under Review requests.

**If the pool ran out.** Usage is paused for all members of that group, not just the person who reported it. Raise the pooled budget and members can send messages immediately. Otherwise the pause lasts until the budget resets for the new month.

**If the user is in several groups with pooled budgets.** By default the largest pooled budget pays first, followed by the next largest with usage remaining. If "Custom order" was saved in the Pooled budget priority card in Organization settings > Usage, the first pooled budget in that list with budget remaining pays.

**If the wrong member limit seems to apply.** Reordering the priority list won't fix this, since priority only decides the order in which pools pay. Use the Member limit from groups setting under Spending defaults to choose which group's member monthly limit applies.